**Q: Once a community skill is removed with Legal Builder Hub's `/uninstall`, is there any record that it happened?**

There should be, because logging is one of the safety rules in the `uninstall` skill of the Legal Builder Hub plugin from Anthropic's claude-for-legal repository. Claude is told to append an entry to `install-log.yaml` with the action `uninstall` and a timestamp. The stated purpose is to keep the audit trail intact. That file sits at:

```
~/.claude/plugins/config/claude-for-legal/legal-builder-hub/install-log.yaml
```

It is the same log Claude is told to check beforehand, along with the installed starter pack table in CLAUDE.md, to confirm that the skill was installed through the hub.